Conversations that accumulate `thinking` blocks turn after turn raise two concerns: how much context they occupy and how they affect prompt caching. The Claude API addresses both through a beta context editing strategy. Passing these arguments to `client.beta.messages.create(...)` in the Python SDK limits retained thinking to the two most recent assistant turns:

```python
betas=["context-management-2025-06-27"],
context_management={"edits": [{"type": "clear_thinking_20251015", "keep": {"type": "thinking_turns", "value": 2}}]},
```

The strategy is thinking block clearing, and `clear_thinking_20251015` is its type identifier.